**Where did the Probe SDK drift notes in the Zoom plugin for Claude come from? Were they checked against real code?**

They were checked against a sample repository, `zoom/probesdk-web`. The partner-built Zoom plugin for Claude, kept in the GitHub repository anthropics/knowledge-work-plugins, helps plan, build and debug Zoom integrations. Its Probe SDK skill carries a reference file, `samples-validation.md`, titled "Probe SDK Sample Validation and Drift Notes," and that file names `zoom/probesdk-web` as the validated sample. The notes have three parts: lifecycle and architecture patterns that the sample confirmed, contradictions and drift indicators between the Zoom Probe SDK docs and the sample, and recommendations for developers who build on the SDK.